**Does removing the manual loop change what the user sees?**

In an example two-tool calendar agent on the Claude API, it does not. The agent runs `claude-opus-5-6` with `list_calendar_events` and `create_calendar_event`, and is asked to check March 30, 2026 and book a planning session free of conflicts. One Python program handles this with its own `while` loop. A second program, about half as long and with no loop of its own, has the same expected reply. The shorter one hands its functions to the SDK's beta tool runner through `client.beta.messages.tool_runner()`.